**Bad arguments reached my Go tool handler during a streaming run**

*My handler choked on an input that didn't match the schema I declared. The tool runs under `NewToolRunnerStreaming` with `EagerInputStreaming` set. Shouldn't the SDK have rejected that input before calling me?*

It won't. In the Claude API Go SDK, the beta streaming tool runner, created with `client.Beta.Messages.NewToolRunnerStreaming`, builds each message and runs its tool calls, but it does not validate a tool's input against the tool's schema. Declaring a schema therefore gives your handler no guarantee from the runner. With `EagerInputStreaming` set on a runner's tool, the handler is where the check belongs: examine the input against what your schema requires before your code acts on it.